**Q: One prospect is easy enough to review, but I've got a whole list. What does the outreach-composer skill show me then?**

For a list, the outreach-composer skill in Anthropic's Small Business plugin tells Claude to show one fully worked example together with the personalization plan. The worked example gives message 1 in full for a single company. The plan includes a table of how message 1 opens for each of the other companies.

In the skill's sample batch of 12 made-up prospects, Ridgeline Property Group is the worked example, and a table headed "How the other 11 open" begins this way:

```
| Company | Message 1 opens with |
|---|---|
| Corwin & Bay | Facilities Manager posting, Apr 2 |
| Fairmount Commercial | Second location opened in February |
```